**Q: I'm reviewing the Fullstory connector's tool list for our team. Apart from building and computing, what tools does Claude get for looking things up?**

The Fullstory listing on the Claude marketplace includes two tools with discovery names, `discover_groups` and `discover_org_context`, plus a set of retrieval tools that begin with `get_`:

- `get_dashboard`
- `get_funnel`
- `get_funnel_sessions`
- `get_journey`
- `get_managed_funnels`
- `get_metric`
- `get_multi_metric_sessions`
- `get_opportunities`
- `get_opportunity`
- `get_opportunity_stats`
- `get_pages`
- `get_segment`

They appear in the same tool list as the connector's `build_` and `compute_` tools, such as `build_funnel` and `compute_metric`.